How much headroom does a used-boat price researcher need? Its developer expects about 200 web lookups and five hours of running per job, and wants to know what will eat into the spending limit.

A Claude Managed Agents session budget limits list cost, which the platform computes continuously at public list rates from three things:

- model tokens, at the list price of whichever model served them
- web searches, at $10 per 1,000
- session running time, at $0.08 per hour

For this job, 200 searches come to $2.00 and five hours of running time to $0.40, so $2.40 of the cap is used before a single token is counted. The developer adds the expected token cost on top and writes the total in cents. A $9.00 ceiling is `"max_list_cost": {"amount": "900", "currency": "USD"}`.